Every Monday, Kwame pastes the same paragraph about his malaria project into a fresh chat, then skims journal alerts by hand. When a new AI model is announced, he can only guess whether switching would help.

All three chores match what learners build in the Claude Academy course AI Fluency for Scientists (beta). The first is a workspace where Claude already knows their research, so they stop explaining it. The second is an agent that finds the new papers in their field and reports to them every week. The third is a five-task benchmark, a repeatable test that shows whether a new model is better at their own work.

Kwame would get these by working through the course's 40 lessons, most of them hands-on exercises in Claude. No AI experience is needed.